A shopkeeper lives beside a site where Prosper Global runs a program. She is not enrolled in it, but she is troubled by how a staff member behaved and wonders whether she can tell anyone. She can. Prosper Global, a global humanitarian organization, runs the Community Accountability Reporting Mechanism, or CARM, for program participants and also for the people living around them. It takes questions, suggestions, and reports of problems, including safeguarding concerns and complaints about staff conduct. Reports reach CARM through hotlines, forms, help desks, and in-person conversations, very often in one of dozens of local languages, among them Burmese, Ukrainian, Spanish, and French. Community feedback mechanisms like CARM are a baseline expectation across humanitarian work, part of the sector's accountability to the people it serves.